The `contact_group:` prefix marks the granular OAuth scopes for Zoom Team Chat's IM Groups endpoints, which manage IM directory groups. This mapping appears in the granular scopes reference of the Zoom plugin, found at `partner-built/zoom-plugin` in Anthropic's knowledge-work-plugins repository. That reference draws on Zoom's developer docs and pairs each Zoom API endpoint with its scopes. Although the IM Groups endpoints sit under Team Chat, they do not use `team_chat:`. Every one of them is listed twice, once with an `:admin` scope and once with a `:master` scope, and none has an unsuffixed form.